**Q: I saw a Trimble SketchUp entry in the Claude marketplace. What is it for?**

A: It is a connector for Claude that creates and iterates 3D models for use in SketchUp. The listing describes it as turning a conversation into a 3D model. You talk with Claude about the thing you have in mind, and Claude produces a model meant to be opened in SketchUp. The word "iterate" in the description matters, because the connector covers revising a model through further versions as well as producing the first one. Its three tools are `build_model`, `get_docs` and `save_model`, and you add it from the listing's "Add to Claude" button.